A graceful stop of a self-hosted Claude Managed Agents worker in the middle of a session still saves memory work, and stopping the session's work item has the same effect. New and changed memory files are uploaded, and the store directories are removed. Deletions, however, are not sent. A memory the agent deleted therefore remains in the memory store, except when an earlier sync had already deleted it there. This applies to the beta support for memory stores in self-hosted sandboxes.